Nadia's company reviews code in its own web tool, yet the pull request badge at the bottom of her Claude Code window sends her to github.com. She also records tutorial videos, and the very long folder path beside the opening logo clutters the first frame of each one.

Claude Code 2.1.119 added a control for each problem. The `prUrlTemplate` setting points the footer PR badge at a custom code-review URL instead of github.com, so the badge can lead to the tool her team uses. The `CLAUDE_CODE_HIDE_CWD` environment variable hides the working directory in the startup logo.

The two are configured in different ways. `prUrlTemplate` is a setting, whereas `CLAUDE_CODE_HIDE_CWD` is an environment variable that Nadia sets before launching `claude`. Both need version 2.1.119 or later.